**Q: Which Claude models can I pair with the MCP connector? I assumed only the newest Opus would work.**

Support is much wider than that. The MCP connector, the beta Messages API feature for reaching remote Model Context Protocol (MCP) servers, works with these model IDs:

- **Fable:** `claude-fable-5-2`, `claude-fable-5-1`, `claude-fable-5`
- **Mythos:** `claude-mythos-5-2`, `claude-mythos-5-1`, `claude-mythos-5`, `claude-mythos-preview`
- **Opus:** `claude-opus-5-6`, `claude-opus-5-5`, `claude-opus-5`, `claude-opus-4-8`, `claude-opus-4-7`, `claude-opus-4-6`, `claude-opus-4-5-20251101`
- **Sonnet:** `claude-sonnet-5-6`, `claude-sonnet-5-5`, `claude-sonnet-5`, `claude-sonnet-4-6`
- **Haiku:** `claude-haiku-5-5`, `claude-haiku-4-5-20251001`

That makes twenty models across five families. Two of the IDs carry a date suffix, `claude-opus-4-5-20251101` and `claude-haiku-4-5-20251001`, so copy those exactly.